**Recovering from a failed session in the Archil EDGAR demo**

A bad disk ID or an expired token can make `on-work.py`, the per-session script of the Archil EDGAR demo in anthropics/claude-quickstarts, exit non-zero. The poller responds by stopping that work item, and the session never returns to the queue. Recovery means fixing `.env` and then creating a fresh session. Concurrency depends on the number of pollers, since the `ant` CLI ends a work item as soon as `on-work.py` returns and each poller therefore handles a single session at once. That number is `WORKERS`, which defaults to 3, and the script that launches them is `start.sh`.